**I'm modelling Claude Managed Agents sessions in our database. What exactly is a session, and what comes back when I fetch one?**

A session is a running agent instance inside an environment, the template that configures container provisioning. The API object's key fields are:

| Field | Meaning |
|---|---|
| `type` | Always `"session"` |
| `id` | Unique session ID |
| `title` | Human-readable title |
| `status` | `idle`, `running`, `rescheduling` or `terminated` |
| `created_at`, `updated_at` | ISO 8601 timestamps |
| `archived_at` | ISO 8601 timestamp, nullable |
| `environment_id` | Environment ID |
| `agent` | Agent configuration object |
| `resources` | Array of attached files, repos and memory stores |
| `metadata` | User-provided key-value pairs |
| `usage` | Cumulative usage |
| `budget` | Spend cap, when one was set at creation |
| `stats` | Timing statistics |

Allow for a null `archived_at` and for sessions created without a budget.